Grades are all that a pub-quiz question writer's test harness saves: one number per attempt, four attempts per topic, with no run counter. The developer wants these Claude runs in a hillclimb eval report and expects to rebuild the logging first.

The grades are enough. In the hillclimb state schema (v2), one repeated run of a case is a `RepResult` with the shape `{ rep?, status?, scores, explanation?, model?, perf?, attachment?, transcript? }`. The only non-optional field is `scores`, typed `{ [metric_id]: number }`. The `rep` number is 0-based and defaults to the array index, so this entry in `state.json` describes reps 0 and 1:

```json
"results": {
  "baseline": [
    { "scores": { "fun": 6 } },
    { "scores": { "fun": 8 } }
  ]
}
```

The other fields can be added once the harness records them.